`mcp_server_url` stays fixed for the life of an MCP credential in a Claude Managed Agents (beta) vault, and `secret_name` stays fixed for the life of an environment variable credential. These two fields are the keys that identify credentials, and keys are immutable. An update can replace the secret value, but it cannot alter the key. When a different server URL or variable name is needed, the procedure has two steps: archive the existing credential, then create a new one with the new key.